**OTLP endpoint and End-user attribution**

**OTLP endpoint** and the other OTLP fields on the Enterprise Admin Console's **Telemetry & updates** page (under **Desktop 3P**) make Claude Code in the terminal send OpenTelemetry data to the organization's collector. **Desktop telemetry export level** has no effect in the terminal. On the **Appearance** page, turning **End-user attribution** off causes the data sent to the collector to leave out `enduser.id`.